**Q: I have a folder of text and I want Claude to answer questions about it. I keep hearing about LlamaIndex. Does Anthropic have a worked example I can start from?**

Yes. The Claude Cookbook has a Python notebook titled "RAG pipeline with LlamaIndex", written by Ravi Theja and published on March 1, 2024. RAG stands for retrieval-augmented generation: relevant text is retrieved from your documents, and the model answers using it. The notebook builds a basic pipeline of this kind for document retrieval and question answering, with LlamaIndex handling loading, indexing and querying, and Claude Opus 5.5 (`claude-opus-5-5`) serving as the LLM. It runs on a Paul Graham essay and ends with a test question answered from that essay.